Mei manages a hospital system's analytics team and is preparing to explain an offer to a candidate who keeps asking what the whole package includes. She needs a clear list of what counts toward pay. The compensation framework in `/comp-analysis`, a skill in Anthropic's HR plugin, divides total compensation into four components.

Base salary is cash compensation. Equity covers RSUs (restricted stock units), stock options or other equity. Bonus covers the annual target bonus and the signing bonus. Benefits cover health, retirement and perks, and the skill marks this component as "harder to quantify". Mei can sort each line of the offer under one of these four headings, bearing in mind that benefits are the part the skill flags as difficult to put a number on.